A thinking block with no conversation record lets a per-model `system` prompt or tool set pass the Claude API's prefix check. The record is the part of a block's `signature` that covers the conversation before it. This pass was observed with blocks from Claude Opus 5. A second case avoids the check entirely: when the current model cannot read a block, that block is never prefix-checked.